# How to escalate effort only for the tasks that fail

Effort is a Claude API setting, with levels such as `low`, `medium` and `high`, that exchanges cost for intelligence. This procedure assumes an outcome check for each task, such as passing tests.

**1. Know the risk of a plain reduction.** Anthropic measured `medium` at about 30% to 52% cheaper than `high` on long coding tasks, and `low` at about two thirds cheaper. Responses also came faster. Scores fell by up to 34 points depending on the model and task, and by 3.3 points on one research agent.

**2. Retry failures at higher effort.** In this Python sketch, `attempt` and `passes` are your own functions, not SDK calls:

```python
def solve(task):
    result = attempt(task, "medium")
    if not passes(task, result):
        result = attempt(task, "high")
    return result
```

Re-running only the failures cost about 40% less than sending everything through `high` in Anthropic's tests, and the pass rate held or improved slightly. Failed tasks take longer because they need a second attempt.

**3. Check the output cap.** `max_tokens` limits how many tokens a response may contain. Raising it is not a saving, but at 64,000 the cost per solved task did not go up and latency was neutral. One coding benchmark solved up to 57 points more tasks at that cap, while another showed no gain.

**4. Request brevity in the prompt.** Asking for shorter answers is the output lever that does reduce spend. It produced 39% fewer output tokens and about 13% lower cost, with faster responses and no quality cost.

**5. Record cost per task beside the pass rate** after every change, because results on your workload can differ from these.